Two developers at an architecture practice have written up how the firm prepares its project reports, with a few scripts to go along. The method changes from time to time, and neither of them wants to run a server just to execute those scripts.

The Skills API on the Claude Platform covers both concerns. A skill is a folder of instructions, scripts, and templates that Claude loads only when a task calls for it. With the Skills API, developers upload and version their own skills, then attach them to any request. The skills run in Claude's code execution sandbox, so the developers have nothing to host. Anthropic says that general availability brought a simpler API for uploading and versioning skills. When the practice revises its report method, the pair can upload it as a new version.